**I assumed an earnings update from Anthropic's earnings-reviewer plugin would have just two or three elaborate charts. Is that how it works?**

No, it calls for more charts and simpler ones. Step 12 of the workflow in the plugin's earnings-analysis skill, from the financial-services repository, asks for 8-12 charts focused on quarterly trends and on what's new. Three style guidelines go with that count. Charts should focus on trends, meaning quarterly progression. They should highlight changes, such as a beat or miss against estimates and estimate revisions. They should also stay simple and clear, and the stated reason is that an earnings update is a fast-turnaround report.